Getting a monthly Claude API balance as part of a subscription depends on which plan you pay for. Only three plans qualify: Max, Ultra, and Team. Someone on Pro who asks whether they can link a Claude Console organization and receive this benefit gets a no, because Pro sits outside the plans eligible for monthly API credits on the Claude Platform.